**Q: If my Modal webhook misses a delivery, the waiting session still gets picked up when the next delivery arrives, right?**

Yes. In the Modal demo of the anthropics/claude-quickstarts repository, the `session.status_run_started` webhook is only a wake-up signal. When a delivery arrives, `modal_sandbox_webhook.py` drains everything that is queued in the self-hosted environment, whichever session the event was about, and starts a Modal Sandbox per claimed session. A session whose own delivery was missed is still in the work queue, so the next delivery that gets through claims it along with the rest. One delivery therefore recovers any deliveries that were missed.